**Q: I uploaded a file to the Claude Files API from C# with a one-hour lifetime, figuring I could extend it if the job ran long. Which call updates the expiry?**

That plan won't work, because a file's expiry can't be changed after the upload. In the Anthropic C# SDK you choose it once, through the `ExpiresInSeconds` property of `FileUploadParams` passed to `client.Files.Upload` (SDK 12.41.0 or later, no beta header). The countdown starts at the upload. Pick a value that covers the full time the job may need the file, since a message referencing an expired file fails. The allowed range is 3,600 seconds (1 hour) to 7,776,000 seconds (90 days).